**Design note: resource attributes versus data point attributes in Claude apps gateway metrics**

OpenTelemetry metrics from Claude Code sessions signed in through the Claude apps gateway carry attributes at two levels. The resource describes the sender, and each data point is an individual measurement. Dashboards need to read the right level.

**Fixed labels appear at both levels.** Labels defined under `telemetry.resource_attributes` in `gateway.yaml`, such as `service.namespace: claude`, are resource attributes. Claude Code also writes each one onto every metric data point, which keeps them filterable in a backend that doesn't index resource attributes. Metrics cardinality control turns that copy off if it isn't wanted.

**A policy can replace the labels.** When a managed policy sets `OTEL_RESOURCE_ATTRIBUTES` in its `env` block, the terminal sessions it matches use that value in place of the gateway's labels. A dashboard filtering on `service.namespace` can miss those sessions unless the policy's value includes it.

**Group membership can differ between levels.** Terminal sessions put `user.groups` on the resource and on each data point and event. If groups change while a session is open, usage after the next silent refresh is tagged with the new groups at the data point and event level, while the resource stays stale until Claude Code restarts. Per-group charts should use the data point or event attribute.

**Prometheus needs one extra step.** Enabling `resource_to_telemetry_conversion` in the OpenTelemetry Collector's Prometheus remote write exporter replaces the data point's groups with the resource's. Listing this processor in the metrics pipeline's `processors`, ahead of the exporter, preserves each series' own `user_groups` label:

```yaml
processors:
  resource/drop-user-groups:
    attributes:
      - key: user.groups
        action: delete
```